**`opusplan` notice when planning uses Sonnet**

`opusplan` in Claude Code plans with Sonnet in two situations: in conversations past 200K tokens, and where Opus isn't allowed. Claude Code 2.1.361, released January 6, 2027, added a notice that appears when `opusplan` plans with Sonnet, which makes the choice of planning model visible.